**1M context without a suffix on Bedrock, Vertex, Foundry and the Claude apps gateway**

Running Opus 4.7+ or Fable in Claude Code through Bedrock, Vertex, Foundry or the Claude apps gateway has given a 1M context window by default since version 2.1.287. That October 1, 2026 release removed the need to add the `[1m]` suffix for those models on those platforms. Anyone who prefers to stay at 200K sets this variable:

```
CLAUDE_CODE_DISABLE_1M_CONTEXT=1
```